**When does the thinking signature show up in a resumable turn?**

The signature comes at the point where the block is complete, and not before. Code that expects every piece of Claude's thinking output to be signed should allow for unsigned, unfinished thinking after a pause. This is how the thinking feature behaves together with Resumable Messages, the Claude API beta enabled by the `resumption` field, where an incomplete `thinking` block has no signature.